**Sign-in rejected after an identity change**

Grace looks after the login system behind her company's remote Model Context Protocol (MCP) server. After she reconfigures the authorization server, developers report that the OAuth sign-in from Claude Code no longer completes.

One thing to check is the issuer named in the authorization response. Claude Code v2.1.323 or later connects through the v2 MCP client runtime. On that runtime, outside compatibility mode, Claude Code fails an MCP OAuth sign-in whose authorization response names an unexpected issuer. Grace should confirm which issuer her reconfigured server now returns.

Compatibility mode, started with `MCP_SDK_GENERATION=v1`, lets such a sign-in continue, but at a cost. With that variable set, a sign-in can complete during an authorization server mix-up attack, and credentials can cross the network unencrypted. The variable should be removed once the servers work without it.